# Design note: who controls cost figures when an application embeds Claude Code

**Problem.** An application runs Claude Code through the Agent SDK and displays `total_cost_usd` to its users. The organization pays contracted rates, so list-price figures disagree with the bill.

**Mechanism.** The `modelPricing` setting (Claude Code v2.1.242 or later) replaces list price with rates that someone supplies. Claude Code has no automatic lookup from the contract or the Claude Console. Once loaded, the rates govern `total_cost_usd` and also `/usage`, the status line, the `--max-budget-usd` limit, and the OpenTelemetry cost metric and events.

**Routes that don't work.** `modelPricing` has managed scope. Claude Code ignores it when it arrives through `--settings` or sits in user, project or local settings. On Windows it is also ignored in the HKCU registry, which users can write to.

**Option A: the organization deploys it.** The four channels are server-managed settings, an MDM policy, a `managed-settings.json` file and a policy helper. Server-managed settings bring a timing effect: every session reports list price until that session's own settings fetch has confirmed the setting.

**Option B: the host application supplies it.** The application sets `CLAUDE_CODE_PROVIDER_MANAGED_BY_HOST` and passes a pricing table through the SDK `managedSettings` option. Two conditions apply. Claude Code must be v2.1.246 or later, and no managed source may set `modelPricing`.

**Resulting behavior.**

| Managed source sets the key | Host supplies a table | Claude Code reports |
| :- | :- | :- |
| Yes | Yes or no | The managed rates |
| No | Yes, on v2.1.246 or later | The host's rates |
| No | No | List price |